# Five mistaken beliefs about Compliance API requests

Habits carried over from other HTTP APIs lead to predictable bugs against the Claude Compliance API.

**"A misspelled parameter is simply ignored."** It is rejected. Any query parameter that an endpoint does not define produces a 400 `invalid_request_error` naming it. Array filters are a frequent near miss: they need a `[]` suffix, as in `activity_types[]`, and a request that drops the suffix gets an error suggesting the defined name.

**"Range filters are written with brackets."** They take a dot. The bracket form fails with this 400:

```text
Unknown query parameter: 'created_at[gte]'. Did you mean 'created_at.gte'?
```

The Safety Cases API goes the other way, with range filters such as `updated_at[gte]`.

**"The version header is optional, since a call worked without it."** Only some endpoints, such as the Security posture endpoint, answer an omission with `anthropic-version: header is required`. The header still belongs on every request, set to an available API version. All endpoints refuse an empty or unavailable value with a 400 that repeats it, such as `anthropic-version: "2026-10" is not a valid version`.

**"Zero asks for the largest size."** On the transcript endpoints for local sessions (run on users' machines) and remote sessions (run in the cloud), `GET /v1/compliance/apps/sessions/local/{session_id}/messages` and `GET /v1/compliance/apps/sessions/remote/{session_id}/messages`, the truncation parameters `tool_use_input_max_bytes` and `tool_result_max_bytes` accept a positive byte count or `-1` for the server maximum. A `0` returns a 400 `invalid_request_error`.

**"Every list response includes `has_more`."** Most paging loops stop when `has_more` is `false`, but the session endpoints never send that field. A loop over them finishes when `next_page`, the token for the following page, comes back as `null`.